The risk categories checked by risk detection on a self-hosted Claude Managed Agents server include prompt injection, data exfiltration, sandbox escape, and credential misuse. One example of what it is for: a support ticket tells the agent reading it to send your customer list to an outside address. If your permission policies, which decide each tool call before it runs, allow that call, nothing stops the agent. Risk detection reports such behavior when it reviews the session.